Priyanka, a QA engineer at a Claude Enterprise organization, copied Anthropic's sample response into her test fixtures. Now she expects Anthropic's own catalog to appear among her company's Plugin collections, and it never does.

Nothing is wrong with her call. The sample for List Plugin Marketplaces (`GET /v1/organizations/plugin_marketplaces`, Claude Plugins API) shows `"source": "directory"`, but `directory`, Anthropic's catalog, is never listed by this endpoint. The `source` field tells where a marketplace's Plugins come from: `manual` when they are uploaded, and `github`, `gitlab` or `public_git` when they are synchronized from a Git repository. Her fixtures should use those four values and tolerate unknown ones, because a value the API does not yet name is returned as stored.

The API is unavailable to Claude Platform (Claude Console) organizations and organizations with HIPAA readiness enabled.